An online course platform routes work to several Claude models: a small one for quiz feedback and larger ones for full lesson plans. The team wants unfinished responses to be continued within the same turn, and needs to know which model IDs in its routing table qualify.

Resumable Messages, a beta feature of the Claude API (beta header `resumption-2026-10-08`) for resuming a turn across several requests, supports these models:

- Fable: `claude-fable-5-2`, `claude-fable-5-1`, `claude-fable-5`
- Mythos: `claude-mythos-5-2`, `claude-mythos-5-1`, `claude-mythos-5`
- Opus: `claude-opus-5-6`, `claude-opus-5-5`, `claude-opus-5`, `claude-opus-4-8`
- Sonnet: `claude-sonnet-5-6`, `claude-sonnet-5-5`, `claude-sonnet-5`
- Haiku: `claude-haiku-5-5`

The team should compare each route with these fourteen IDs. Quiz feedback on `claude-haiku-5-5` and lesson plans on `claude-opus-5-5` both qualify. The only supported ID numbered below 5 is `claude-opus-4-8`.